The Video SDK macOS runbook in the partner-built Zoom plugin for Claude gives a four-step lifecycle order for a Zoom Video SDK app under the heading "Confirm Lifecycle Order":

1. Initialize the SDK client/context and register event listeners.
2. Generate or fetch the session token from the backend.
3. Join the session and establish media streams.
4. Handle participant, media and control events during the active session.

Listener registration therefore comes first, ahead of both the token and the join.